# Decision guide: what the ip-legal setup does with an existing profile

The cold-start-interview skill of the `ip-legal` plugin (GitHub repository anthropics/claude-for-legal) keeps a lawyer's practice profile, a written record of how their IP practice works, at `~/.claude/plugins/config/claude-for-legal/ip-legal/CLAUDE.md`. The skill tells Claude to read that file first and choose a path from what it finds.

| State of the profile | What Claude is told to do |
|---|---|
| The file does not exist | Start the interview. |
| It contains `<!-- SETUP PAUSED AT: -->` | Greet the user and offer to resume from that section. |
| It has `[PLACEHOLDER]` or `[Your Company Name]` markers and no pause comment | Treat the template as never completed; offer to start fresh or to resume where the placeholders begin. |
| It is populated, with no placeholders and no pause comment | Skip the interview unless `--redo` is passed. |

**Is there an older copy in the cache?** A populated CLAUDE.md may sit at the old location, `~/.claude/plugins/cache/claude-for-legal/ip-legal/*/CLAUDE.md`, while the config path has none. In that case the instruction is to copy it to the config path and show the user what was migrated.

**Does the lawyer want to start over?** Passing `--redo` is one trigger. An explicit request is another, such as "let's redo the interview" or "my enforcement posture changed". Either way, Claude is to interview again and display a diff before overwriting the existing profile.

**When a profile gets written,** Claude is directed to use the template at `${CLAUDE_PLUGIN_ROOT}/CLAUDE.md` as the scaffold of sections, create any missing parent directories for the config path, and keep the lawyer's own words wherever possible.